An administrator reviewing traces for Claude Managed Agents finds session activity at times when none of her company's services made a call. Each entry sits in its own trace, unconnected to any application code.

This is expected behavior of OpenTelemetry tracing in the Claude API. The API emits an `anthropic.sessions.<method>` span, such as `anthropic.sessions.create`, for each authenticated request to an endpoint of the Sessions API. That includes requests that the platform sends on a user's behalf. Two examples are a message sent in the Claude Console and a session that a scheduled deployment starts. Each of these requests gets its span in a new trace.

She can compare the unexplained traces with colleagues' Console use and with scheduled deployments. Any count of these spans includes such platform-sent requests alongside her application's own.